**From raw sequencing data to verified outputs in seven steps**

Getting from data to checked results with an nf-core pipeline follows a fixed order. Public GEO/SRA data is acquired first if needed (Step 0). An environment check comes next and must pass (Step 1). The pipeline is selected and confirmed with the user (Step 2), and its test profile is run and must also pass (Step 3). A samplesheet is created (Step 4), the run is configured and launched once the user confirms the genome (Step 5), and outputs are verified (Step 6). This sequence is the workflow checklist of the `nextflow-development` skill in Anthropic's Bio-Research plugin.